**How urgent is a `*_changed` cache miss reason if my cache read count still looks great?**

Not very. On a turn that passed a real `previous_message_id` to Claude API cache diagnostics, a `cache_miss_reason` of `model_changed`, `system_changed`, `tools_changed` or `messages_changed` says that the request differs from the previous one. When `usage.cache_read_input_tokens` is high at the same time, the change occurred late in the prompt, and an earlier `cache_control` breakpoint still hit the prompt cache.

This combination is rare. It is worth fixing, but the impact is low, so put turns with a `*_changed` type and low or zero cache reads ahead of it. Both signals can be true at once because diagnostics compares request structure, independent of whether the cache hit.